**Worked Example: The Broken Heater Eviction**

The `memo` skill in the legal-clinic plugin of Anthropic's anthropics/claude-for-legal repository illustrates its IRAC scaffold (Issue, Rule, Application, Conclusion) with an eviction involving a broken heater.

**Issue.** The word "habitability" alone would be rejected as a topic label. The issue is written as a question: "Can the client assert a habitability defense to the eviction based on the broken heater, and if so, does it offset the rent owed?" Any further issue in the case would get an IRAC block of its own.

**Rule.** This part is treated as a research gap, so it tells the student what to find and where to begin:

```
[RESEARCH NEEDED: [State] habitability doctrine — warranty of habitability
elements, what conditions qualify, remedies available including rent offset.
Start with: [State] landlord-tenant statute, then case law on heater/heat
specifically. See /research-start for a roadmap.]
```

With high confidence in the general framework, the skill may add a starting point, explicitly marked unverified: most jurisdictions recognize an implied warranty of habitability requiring landlords to maintain conditions fit for human occupation, and breach may give rise to rent withholding, repair-and-deduct, or rent abatement. The flag `[VERIFY: [State]'s specific elements and remedies]` follows.

**Application.** The relevant facts are listed, and the applying is left to the student:

```
[STUDENT ANALYSIS: Apply the rule to the facts. Key facts to address:
- Heater broken since November — how long is "unreasonable"?
- Client notified landlord [when? how? documented?]
- Landlord's response or lack thereof
- [State]-specific: does client need to have given written notice?
  deposited rent in escrow? other procedural prerequisites?]
```

**Conclusion.** No outcome is supplied; the block is only a prompt:

```
[STUDENT CONCLUSION: Based on your research and analysis above, what's the
likely outcome? How strong is this defense? What are the weaknesses?]
```